Claude Code normally adds entries from an engineer's own settings to a managed list. That raises a risk for an administrator whose managed settings deny sandboxed reads of a path such as `~/.ssh`, because a personal `allowRead` entry might make the path readable again. Keeping denied paths closed against such entries takes one more managed value, placed in the `filesystem` object under `sandbox`: `"allowManagedReadPathsOnly": true`.